The Personal Finance hub in Claude (beta, US only, Pro, Max, and Ultra plans) has its own training rule: conversations held there aren't used to train Anthropic's models. For anything shared with Claude outside the hub, the user's privacy settings apply. Financial data appears in the conversation and stays in chat history until the chat is deleted, subject to Anthropic's data retention practices. The service providers that host Claude also handle bank data, and Plaid, which connects Claude to banks, handles it under its own terms and privacy policy.